`claude-lock.json`, the lockfile that `ant apply` writes to track Claude API resources, must reach the default branch after every CI run. If it never gets there, the following run has no record of the new resources and creates them again, and that includes scheduled deployments. The outcome differs when the first run also updated a resource: in that case the next run refuses to apply.